Four tool names share the prefix `ZohoMCP_`: `ZohoMCP_listTools`, `ZohoMCP_getSchema`, `ZohoMCP_getFeatures` and `ZohoMCP_executeTool`. Together they make up the full list of tools shown on one page of the Claude marketplace, claude.com/marketplace/plugins/zohobooks. That page is the listing for the Zoho Books plugin, which lets users ask Claude about their accounting data and create or update records by chat.